The API keys page (platform.claude.com/settings/keys) and the Admin keys page (platform.claude.com/settings/admin-keys) of the Claude Console gained an expiration choice on July 8, 2026. When creating an API key or an Admin API key, a developer could pick a preset, enter a custom duration, or select **Never**. Keys created earlier were unaffected. Anthropic emails the key's creator before expiration, provided the key has a lifetime of at least 7 days.